An HTML email summarizing threat intelligence is the end product of one sample Falcon Fusion workflow. To get there, a Falcon Next-Gen SIEM detection starts the workflow, an event query retrieves the full details, and any user, host, domain, URL, file indicator or IP indicator that turns up is enriched in parallel through HTTP calls to VirusTotal or DomainTools. The summary comes from an LLM completion action. This workflow is the one requested by the example prompt in the Claude marketplace listing for the CrowdStrike Falcon Fusion plugin.